# Lab Exercise: Observe Thinking and Vary Effort on Claude Opus 5.6 in Java

**Aim.** Send one question through the Claude API Java SDK, print Claude's summarized reasoning beside its answer, then change the effort level.

**Step 1: the baseline.** Import `MessageCreateParams`, `ThinkingConfigAdaptive` and `ContentBlock` from `com.anthropic.models.messages`. The variable `client` is an `AnthropicClient`.

```java
MessageCreateParams params = MessageCreateParams.builder()
    .model("claude-opus-5-6")
    .maxTokens(16000L)
    .thinking(ThinkingConfigAdaptive.builder()
        .display(ThinkingConfigAdaptive.Display.SUMMARIZED)
        .build())
    .addUserMessage("What is 27 * 453?")
    .build();

for (ContentBlock block : client.messages().create(params).content()) {
    block.thinking().ifPresent(t -> System.out.println("[thinking] " + t.thinking()));
    block.text().ifPresent(t -> System.out.println(t.text()));
}
```

Both `block.thinking()` and `block.text()` hand back an `Optional<T>`, so each line prints only for its own kind of block. Inside the lambda, `t.thinking()` or `t.text()` yields the string. Calling `.stream().flatMap(...)` is another way to handle the optionals.

**Step 2: remove the display line.** Delete `.display(...)` and run again. The thinking text now comes back empty, since display defaults to omitted on Opus 4.7+ (which includes Opus 5.6), Sonnet 5+, Fable 5/5.1/5.2 and Mythos 5/5.1/5.2. Put the line back before continuing.

**Step 3: add effort.** Adaptive thinking leaves the timing and amount of reasoning to Claude. Pairing it with an effort level on the same builder gives control over cost versus quality. Import `OutputConfig` from the same package and insert this before `.build()`:

```java
.outputConfig(OutputConfig.builder()
    .effort(OutputConfig.Effort.LOW)
    .build())
```

Run it, switch `LOW` to `MAX`, run it again, and compare the two outputs.